Sometimes the Claude Code install script URL returns an HTML page where a script was expected, and the error takes different forms. CMD reports `< was unexpected at this time`. `Invoke-Expression` or `iex` produces parse errors quoting HTML tags or CSS, or a `ParserError` with `ParseException`. The remaining signs of the same HTML response are `The term 'System.Xml.XmlDocument' is not recognized` and `syntax error near unexpected token '<'`.